**First week with the Python SDK. I need my agent session's spending limit changed to $5. Do I pass `5`, `5.0` or `"5.00"`?**

None of those. In Claude Managed Agents (beta), `amount` is a whole number of US cents written as a string, so $5 is `"500"`. Decimal forms such as `"5.00"` are rejected.

```python
updated_session = client.beta.sessions.update(
    session.id,
    budget={
        "type": "limit",
        "max_list_cost": {"amount": "500", "currency": "USD"},
    },
)
print(updated_session.budget.max_list_cost.amount)  # 500
```

Two conditions apply. The session must already have a budget, because one can't be added after creation. The $5 must also be strictly greater than the list cost (spend at public list rates) that the session has consumed so far, or the update returns a 400 error.